**What a good reply to an Inference hooks verdict request looks like**

An AI security server serving Claude Enterprise Inference hooks has to answer in time, with HTTP 200, and with a body that is a valid verdict. Missing any of the three produces its own failure in the connection test. Answering with a redirect, which is never followed, or with any other status shows up as "Non-200 status". A reply whose body can't be read as a verdict is reported as "Unparseable response". When the time limit passes with no verdict, the label is "Timeout".